**Code review: error handlers on two guards in a Claude Code mod**

The change under review adds `.catch` handlers to two JavaScript hooks, where `guard` and `promptGuard` are the mod's own hook functions:

```javascript
on('tool.call', { tool: 'Bash' }, guard).catch(async () => {
  return { deny: 'Guard failed' }
})
on('prompt.submit', promptGuard).catch(async () => {
  return { deny: 'Guard failed' }
})
```

**Good: each guard has its own handler.** `on` returns a registration and `.catch` attaches to that single hook, so two hooks need two handlers to fail closed.

**Fix: the Bash handler ignores timing.** `guard` may fail after its call to `next`, which passes the event on, has already resolved. A `deny` returned at `tool.call` at that stage withholds the result from Claude. Check `next.called` and hand back the existing result in that case.

**Fix: `prompt.submit` has the wrong refusal.** It takes `{ drop: 'the reason' }` when `next.called` is false. The `{ deny: 'the reason' }` form is the one that a `config.set` guard returns with this same handler shape.

**Suggestion: include the cause.** `next.error.kind` says why the handler was asked, for example `'throw'` or `'timeout'`.

```javascript
on('tool.call', { tool: 'Bash' }, guard).catch(async ($, e, next) => {
  if (next.called) return next(e)
  return { deny: 'Guard failed: ' + next.error.kind }
})
on('prompt.submit', promptGuard).catch(async ($, e, next) => {
  if (next.called) return next(e)
  return { drop: 'Guard failed: ' + next.error.kind }
})
```

**While testing:** Claude Code reports a failed hook in one line that names the mod, the event and the reason, such as `my-mod: tool.call hook skipped: threw Error: boom`. Where to read that line depends on the session.